"Noise floor" names a number computed on an eval's target metric when comparing Claude API prompts or configurations. It equals half the width of the 95% confidence interval on the paired difference, evaluated at the current n × R, where n counts cases and R counts reps (repeated runs of each case). The input is the baseline run, and R must be the rep count that the baseline really used. The figure describes how much resolution the eval has at its present size.